`tres-import-contacts` is the skill in the TRES Finance plugin for Claude Code that imports address book entries from a CSV or XLSX file. It lists very large files, defined as more than 500 rows, as an edge case. For such a file, the skill tells Claude to warn the user that the import will take a while and to ask for confirmation.